Needing clean, consistent data caused an earlier AI platform to fail at a global food and beverage company. Its legacy systems held conflicting records while databases were being merged and business units renamed. The company then came to Athena Intelligence, as Anthropic's case study on Athena recounts. Brendon Geils, Athena's CEO, recalled that the year before, his team would have told customers to clean their data first, and he claimed the agents had since become "better than humans at handling messy data."